# Explained: Why a Script Can Do What the Claude Console Blocks

A developer on Claude Platform notices something odd. In the Claude Console she can't open a Claude Managed Agents session, but the code she runs with her API key meets no such restriction. Nothing is misconfigured. She is a Workspace Limited Developer, and that role's limits exist only in the Console interface.

A workspace is a section of an organization with its own members and keys, and a member's role can differ from one workspace to the next. Five roles exist:

- **Workspace User** is confined to the playground.
- **Workspace Limited Developer** creates and manages API keys and uses the API, with some Console limits.
- **Workspace Developer** creates and manages API keys and uses the API.
- **Workspace Admin** manages workspace settings and members.
- **Workspace Billing** views workspace billing information.

The Console limits on the second role form a short list. For Claude Managed Agents, the member can't open or start sessions, open memory stores, or manage deployments. On the Files page, the member can't download or delete files.

These limits help members avoid seeing session content by accident, and they don't amount to a security control. Once the developer authenticates with an API key or runs `ant auth login`, her access equals that of a Workspace Developer. An admin who wants her to have no API use in a workspace should look at Workspace User rather than the limited role.

Admins who check her role through the Admin API will see a different word from the Console label. The value is `workspace_restricted_developer`, with "restricted" in place of "limited".